# On-call card: a Docker Compose MCP tunnel token switch has stalled

**Scope:** a Claude Enterprise MCP tunnel install on Docker Compose, partway through moving to a new connect token (the credential that the tunnel client reads at startup). The switch stores the new token, starts a second tunnel client whose ID is in `$NEW`, and removes the old client, `$OLD`, only if the new one has authenticated.

**Use this card when** the command that stops the old client reports `at capacity`, or when two runs of it have both printed nothing. A single silent run only calls for running it again, and `relay authenticated` means continue with the switch.

**Current state.** The old tunnel client continues to serve. The file `data/connect-token` now holds the new token, and that is what the old client would read after a restart.

**First action.** Keep the terminal that ran the switch, because `$NEW` was set in that shell. Read the cause, then remove the second client:

```bash
docker logs "$NEW"
docker rm -f "$NEW"
```

**If the fix has to wait.** Fetch the old token from your secrets manager and store it again. This is the **Store the new token** command, run from the deployment directory, with the old token entered at the prompt:

```bash
(
  sudo -v && printf 'Connect token: ' && read -rs TOKEN; echo
  [ -n "$TOKEN" ] && printf %s "$TOKEN" |
    sudo install -m 0400 -o 65532 -g 65532 /dev/stdin data/connect-token &&
    sudo ls -l data/connect-token
)
```

The listing should show the current time and a size above zero.

**Prerequisite for this card.** The old token must be in the secrets manager before the switch overwrites the file, and it must remain there until it is revoked.